Crew leads at a landscaping company add notes such as "use native shrubs" while Claude drafts a planting plan. Most notes go through, but a few bounce with a 400.

The plan runs as an outcome in Claude Managed Agents (beta), meaning a rubric-graded goal sent with `user.define_outcome`. The bounces match moments when the session is waiting on the client, shown by `stop_reason: requires_action`. In that state it takes only settle events, so a mid-outcome `user.message` is rejected with a 400, and so is a chained `user.define_outcome`.

One fix is to hold notes until the wait is over. Another is async tools, with which the steering `user.message` is usually accepted at `requires_action`. In Python:

```python
session = client.beta.sessions.create(
    agent=AGENT_ID,
    environment_id=ENVIRONMENT_ID,
    async_tools={"type": "enabled"},
    title="Planting plan",
)
```

"Usually" is short of a guarantee, so the 400 handler stays. The exception covers steering messages only.